# Design note: what a Kubernetes manifest doesn't cover for Claude Code self-hosted runners

Claude Code self-hosted environments (public beta, Team and Enterprise plans) run cloud sessions on runners we deploy. Three parts of operating them on Kubernetes sit outside the Deployment manifest.

## The environment secret

The key from the admin UI's **Copy environment key** step must not land in shell history, so it goes through a temporary file. The namespace comes first.

```bash
kubectl create namespace claude-runners
(umask 077 && cat > ./environment-secret)
```

At the second command, the operator pastes the key, presses Enter, and then presses Ctrl-D. Next comes the Secret, after which the operator deletes `./environment-secret`:

```bash
kubectl create secret generic claude-runner-environment-secret -n claude-runners --from-file=environment-secret=./environment-secret
```

## The process and thread limit

`pids.max` is the file holding a cgroup's limit, which counts threads as well as processes. A Pod spec can't set it, so we set `podPidsLimit` in the kubelet configuration on nodes that host runners. One Pod's containers share the resulting limit.

To verify what is in force, read `pids.max` on the node in the runner's cgroup directory and then in each parent directory. The smallest value is the effective one. A level that reads `max` adds no limit of its own.

## Detecting a stuck runner

The runner's `GET /healthz` endpoint listens on port 8080 by default, and `--health-port` moves it. Once startup is complete, a live process always gets a `200` from it. Probes on that path therefore catch a dead runner and miss a stuck one. Our monitoring needs its own alert on the `last_poll_age_seconds` series from `/metrics`, which is how a runner that stopped polling for work gets caught.